**A self-hosted runner refuses to start before reaching the proxy**

If a Claude Code self-hosted runner (public beta, Team and Enterprise plans) declines to start without ever contacting your egress proxy or the control plane, look for conflicting `Proxy-Authorization` settings. One cause is configuring two token sources, which includes passing one flag while the other's environment variable is set; the pair in question is `--proxy-authorization-command` and `--proxy-authorization-file`, available from v2.1.238. A second cause is using one of those flags together with `--nested-model-access`, which you resolve by dropping the proxy-authorization flag or disabling `--nested-model-access`.